**Q: How do I fence in an unattended Claude Code run so it can't touch the wrong things or run forever?**

Treat those as two separate limits. For what the run may touch, the options are permission rules, the `dontAsk` permission mode (which refuses most calls that would have prompted and weren't pre-approved), a container or VM, a worktree (a separate checkout of the repo), or restricting it to the one branch it may push to.

For what stops it, give it a cap on turns or spend. With `claude -p`, the form that runs once and exits, pass `--max-turns` or `--max-budget-usd`. A spend limit also serves as a cap. Decide on both kinds of limit with the specific task in mind before you walk away.